A startup programmer building a Django app with Stripe payments worries that her coding assistant will write calls to methods that are outdated or never existed. For projects like hers, the claude-automation-recommender skill in the Claude Code Setup plugin recommends context7, an MCP (Model Context Protocol) server. The skill's stated value for context7 is that Claude fetches live documentation instead of relying on training data, reducing hallucinated APIs and outdated patterns.

It suggests context7 for projects using popular libraries or SDKs: frontend frameworks (React, Vue, Angular), backend frameworks (Express, FastAPI, Django), ORMs (Prisma, Drizzle), third-party APIs (Stripe, Twilio, SendGrid), cloud SDKs (AWS SDK, Google Cloud) and AI/ML libraries (LangChain, OpenAI SDK). Her project matches on two counts, Django as a backend framework and Stripe as a third-party API.